A new user-facing helper for the official C# SDK for the Claude API usually arrives with an example, and its pull request should mention what needs documenting, because the user docs are kept outside the repository. The example project targets `net8.0` and should take its credentials from the environment. Leaving it unregistered causes trouble: `./scripts/lint` fails, and `./scripts/build` only compiles examples through one solution file. In anthropics/anthropic-sdk-csharp, that file is `examples/Anthropic.Examples.sln`.